**What `mcp_tool_result` can contain**

`mcp_tool_result` delivers a tool's output inside the same Messages API response as the call, when the MCP connector (beta) is used with a remote Model Context Protocol server. Its `content` array holds `text` blocks. It also holds `image` blocks when the request gets images from MCP tools, which takes `mcp-client-2026-11-21` as the only MCP beta header.

```json
{
  "type": "mcp_tool_result",
  "tool_use_id": "mcptoolu_014Q35RayjACSWkSj4X2yov1",
  "is_error": false,
  "content": [
    {
      "type": "text",
      "text": "Hello"
    }
  ]
}
```